A build-failure triage bot copies Claude's reply into its history with an allow-list of three block types: `thinking`, `text`, and `tool_use`. A cleanup step also sorts the blocks by type. Some requests that return test logs now fail with a 400 error.

Both steps break the Claude API's rules for thinking with tool use. The allow-list omits `redacted_thinking`, a second kind of thinking block that must go back too. Keeping `thinking` while dropping `redacted_thinking` leaves the turn incomplete and can return a 400 error. The sort is a separate fault: editing, reordering, or dropping some blocks of a run returns a 400 error.

The remedy is to delete both steps. When the bot returns a tool result, it sends the assistant message whole, with all `thinking` and `redacted_thinking` blocks in the order in which they came.